**Q: Custom verification loops in Claude Code aren't only for fuzzy judgment calls, are they? I think a hard yes-or-no rule would fit too.**

You're right. According to Delba de Oliveira's July 22, 2026 article on verification loops, a check doesn't have to be qualitative, and anything you keep having to enforce by hand qualifies for capture as a loop, a cycle where Claude checks and attempts to fix its work. The article's example is "Reject any migration that drops a column without a backfill step." That's a deterministic rule which no generic linter will catch but a project-specific one will.